Developers who wanted to try Anthropic's new context management features on September 29, 2025 had three places to do so: natively on the Claude Developer Platform, in Amazon Bedrock, or in Vertex AI from Google Cloud. The release status on that date was public beta. The two features offered through these routes were the memory tool and context editing.